**Worked example: checking the options before switching models in a Slack thread**

Priya's company is on an Enterprise plan and uses Claude Tag, the Slack form of Claude that is available on Team and Enterprise plans only. She is partway through a thread with Claude and wants a different model for the remaining work.

Her first step is to ask what she can pick from. A plain-language question in the thread is enough:

```text
@Claude what models can I use here?
```

Claude answers with the current list. In Claude Tag the options include Opus and Sonnet models, taken from those her organization allows. Priya doesn't need to remove anything from the answer herself, since the models Claude offers for a switch have been filtered to the allowed set in advance. The same holds for the direct message model selector on the Claude app's **Home** tab, which appears when model selection is enabled for the organization.

Suppose Claude Opus 5.5 is among the models listed. She requests it:

```text
@Claude switch to Claude Opus 5.5 for the rest of this thread.
```

Each reply's footer names the model behind it. The acknowledgment still carries the old model's name because Claude writes it before the change takes effect, and the following reply shows Claude Opus 5.5. The change covers this thread only.

Now suppose she had skipped the first step and named a model missing from her organization's list. Claude would tell her that model isn't available, and the thread would keep running on its existing model. She could then ask for the list and try again with a model that appears on it.